**Q: Minimum touch target size in the Design plugin's accessibility-review skill? And what else is grouped with it?**

The minimum is 44x44 CSS pixels. The accessibility-review skill, from the Design plugin in Anthropic's knowledge-work-plugins repository, lists that as criterion 2.5.5 under the Operable heading of its WCAG 2.1 AA quick reference. Three other criteria share the heading, and all three concern keyboard use or focus. Criterion 2.1.1 requires that all functionality be available via keyboard, 2.4.3 calls for a logical focus order, and 2.4.7 calls for a visible focus indicator. With 2.5.5, that makes four Operable criteria in the skill's list.